**Q: If my Claude Code hook calls an MCP tool and that call fails, can I make the action stop?**

Yes, from Claude Code 2.1.328 (November 19, 2026) onward. That release added `"onFailure": "block"` for `mcp_tool` hooks, the hook type for MCP tools. With it set, a hook whose call fails blocks the action.

Put this field on the `mcp_tool` hook:

```
"onFailure": "block"
```

The option works as it does for command hooks and HTTP hooks, which already had it. If you have seen it described only for those two types, that predates 2.1.328. Run `claude --version` to check that your installed version is recent enough.